# What an `Edit|Write` matcher does and does not cover in Claude Code

**Why do a formatting hook and a protection hook share one matcher?**
Hooks are shell commands that Claude Code runs on lifecycle events, and the matcher `Edit|Write` limits a hook to Claude's two file-editing tools. The event sets the timing: `PreToolUse` runs before the tool call and `PostToolUse` runs after it.

**What is the after-edit use?**
Formatting. A `PostToolUse` entry with the matcher `Edit|Write` in the project's `.claude/settings.json` can hold a hook of type `command` that runs this line:

```bash
f=$(jq -r '.tool_input.file_path') && npx prettier --write --ignore-unknown "$f"
```

`jq` extracts the path of the edited file and must be installed, with `brew install jq` on macOS or `apt-get install jq` on Debian and Ubuntu.

**What is the before-edit use?**
Guarding sensitive files such as `.env`, `package-lock.json` or anything in `.git/`. A `PreToolUse` script compares the target path with protected patterns. On a match it prints a message to stderr and exits with code 2, which blocks the edit and gives Claude the message as feedback.

**Where is the gap?**
Shell commands bypass both hooks. Prettier does not run when a `Bash` command rewrites a file, and Claude can still change a protected file through the shell.

**How is the gap closed for formatting?**
A `FileChanged` hook reformats a specific file however it changes.

**And for protection?**
It takes two more layers. `Edit` deny rules under `permissions.deny` in `.claude/settings.json`, one per path, block some of the shell commands, and `Edit(/.env)` names the `.env` in the project root. Those rules still leave Claude other ways to change `.env`. Configuring the sandbox limits which files commands can write to.